Rejecting a token on its second use would turn away legitimate requests from self-hosted Claude Managed Agents. The server signs one JWT naming the agent per tool listing or tool call, and that one operation can span multiple requests to the MCP server or gateway, each with an identical token. A receiver has to allow for the repetition. In practice, it accepts a request whose `jti` claim repeats an earlier one.